A genealogy service runs a Python agent on Claude Opus 5.6 that searches parish records for hours. Once a family branch is ruled out, its search results serve no purpose, yet they stay in the conversation. The developer has been cutting messages out of the history by hand.

Context editing, a beta feature of the Claude API, does this pruning. It clears stale tool results and thinking blocks from the transcript and keeps the conversation structure intact. The cleared content is removed and nothing replaces it, which suits dead-end searches. Summarizing is the job of compaction, a separate feature.

The agent calls `client.beta.messages.*` with the beta `context-management-2025-06-27` and lists a strategy such as `clear_tool_uses_20250919` in `context_management.edits`. Claude Opus 5.6 gets no warning before tool results are cleared, so the developer tests that it saves what it needs to memory in time.